**Code review: comments in a Python client module for Claude Models on Google Cloud (Anthropic managed)**

The pull request adds this module, which uses the Python SDK client for the Anthropic managed offering:

```python
from anthropic import AnthropicGoogleCloud

# This model ID is permanent; no need to revisit.
MODEL_ID = "claude-haiku-4-5-20251001"

# Billing or access trouble? Ask Anthropic Support.
client = AnthropicGoogleCloud()
```

**Reviewer, on the client.** This line is correct. `AnthropicGoogleCloud()` reads the project and workspace ID from environment variables, so neither is passed here.

**Reviewer, on the model comment.** The ID has the right form, since models earlier than Claude 4.6 take a hyphen before the snapshot date on this offering rather than `@`. Please drop the word "permanent", though. Anthropic retires older Claude models on a regular basis as safer, more capable ones come out. Its deprecations page lists all API deprecations and names a recommended replacement, so link to that.

**Reviewer, on the support comment.** This points readers to the wrong company. For Claude Models on Google Cloud (Anthropic managed), Google Cloud Support takes questions about billing, access, and the Google Cloud account. Anthropic Support is the contact for models, API errors, and rate limits. Someone who only needs to manage the subscription or its billing can go to Google Cloud Marketplace.

**Revised module:**

```python
from anthropic import AnthropicGoogleCloud

# Deprecations and recommended replacements:
# https://platform.claude.com/docs/en/about-claude/model-deprecations
MODEL_ID = "claude-haiku-4-5-20251001"

# Account, access, billing questions: https://cloud.google.com/support
# Subscription and billing: https://console.cloud.google.com/marketplace
# Models, API errors, rate limits:
# https://support.claude.com/en/articles/9015913-how-to-get-support
client = AnthropicGoogleCloud()
```